**Create a Memory URL on Google Cloud (Anthropic managed)**

The Create a Memory endpoint of the Claude API (beta) stores a new memory, a text document at a path, in a memory store. On Google Cloud (Anthropic managed) its full URL is:

```
https://claude.googleapis.com/v1/projects/$ANTHROPIC_GOOGLE_CLOUD_PROJECT/locations/global/workspaces/$ANTHROPIC_GOOGLE_CLOUD_WORKSPACE_ID/invoke/v1/memory_stores/$MEMORY_STORE_ID/memories
```

Three shell variables fill it in. `$ANTHROPIC_GOOGLE_CLOUD_PROJECT` holds the Google Cloud project, `$ANTHROPIC_GOOGLE_CLOUD_WORKSPACE_ID` holds the workspace ID, and `$MEMORY_STORE_ID` holds the ID of the target memory store, a value of the form `memstore_...`.